**How many sessions one Bedrock list page holds**

One page of Managed Agents sessions on Amazon Bedrock contains at most 100 items. That figure is both what the beta endpoint `GET /anthropic/v1/sessions` uses when no page size is given and the highest value it allows. A client that prefers smaller pages, such as ten sessions at a time, passes a lower integer in the query parameter that controls results per page, which is called `limit`.

```http
GET /anthropic/v1/sessions?limit=10
```